**Self-check quiz: Content Credentials and Claude's code execution sandbox**

On the Claude API, supported media that Claude produces with the code execution tool receives a C2PA Content Credential, a signed manifest in the file's metadata, when downloaded through the Files API. Answer before reading each solution.

**1. Claude generates `intro.mov`, `logo.avif`, `theme.flac` and `brochure.pdf`. Which download lacks a credential?**
The PDF. PDFs, text files and office documents are not supported for signing. MOV, AVIF and FLAC are supported, along with PNG, JPEG, GIF, WebP, TIFF, HEIC, SVG, MP4, MP3, WAV and M4A.

**2. You upload a photograph that a camera already signed. What happens to its credential?**
It stays. Uploaded files are stored as-is, with any Content Credentials they arrived with. Signing concerns the files that Claude produces in the sandbox.

**3. Can the manifest tell you which company made the API request?**
No. It holds nothing on the developer, the organization or the request. Its contents are the issuer, Anthropic, a timestamp, and this action description: "Claude provided this file at the request of a user and may have created or modified the file contents."

**4. What do you use to examine a credential?**
Any C2PA-compatible tool works. The open-source c2patool command-line utility is one.

**5. A JPEG shows no credential. Was it made without Claude?**
That cannot be concluded. Four ordinary actions remove the credential: re-encoding, format conversion, taking a screenshot and running a tool that strips metadata. A JPEG that went through any of them may have come from Claude.